About 2 seconds is the wait that the reference archive routine for Claude Managed Agents allows: 10 tries with a 200 ms pause between them. The wait exists because the streamed idle event arrives slightly before the queryable status changes, a gap called the post-idle status-write race. In TypeScript:

```ts
let s
for (let i = 0; i < 10; i++) {
  s = await client.beta.sessions.retrieve(session.id)
  if (s.status !== 'running') break
  await new Promise(r => setTimeout(r, 200))
}
if (s?.status !== 'running') {
  await client.beta.sessions.archive(session.id)
}
```

If the last status read is still `running`, the archive call is skipped and the session is left to settle or is escalated. Open workflow runs must also end before archiving.